**Holding a tool back until the application is ready**

A travel assistant on the Claude API might offer its five-day forecast only once the user enters a planning mode. The tool is listed in `tools[]` from the first request but flagged so that it starts hidden, and a system message surfaces it when the mode switches. The flag is `"defer_loading": True`, the surfacing block is `tool_addition`, and the feature is mid-conversation tool changes (beta; header `inline-tools-2026-09-15` or `mid-conversation-tool-changes-2026-07-01`; Claude Sonnet 5 excluded).

```python
# Python
tools = [
    {"name": "get_forecast", "description": "Get 5-day forecast",
     "input_schema": {"type": "object", "properties": {"city": {"type": "string"}}},
     "defer_loading": True},
]

messages.append({"role": "system", "content": [
    {"type": "tool_addition", "tool": {"type": "tool_reference", "name": "get_forecast"}},
]})
```